**Q: We inherited an eval for a Claude-powered app from another team. How do we know it's safe to optimize against?**

Prove two things before the first hill-climbing round. First, the mechanism you plan to tune is wired in: changing it really affects what the eval runs. Second, the headline score recomputes from the raw per-case results, so the number you'll be chasing isn't mis-aggregated. Skip these and you may spend rounds tuning a disconnected mechanism or moving a badly computed figure. In that case the loop "improves" an artifact and ships nothing. Both checks belong at the start, before any change is made.